**New to this. Claude Code says my model "isn't recognized" and asks "did you mean" something else. Do I have to change it?**

Only if you made a typo. The warning takes one of two forms:

```text
⚠ Model "<model>" isn't recognized · did you mean "<suggestion>"?
Claude Code doesn't recognize the model "<model>". Did you mean "<suggestion>"?
```

Both mean that Claude Code doesn't recognize the model ID you set, and that the ID nearly spells a model name or alias it does know. If you mistyped it, change it to the suggestion wherever you set the model, such as the `--model` flag, `ANTHROPIC_MODEL`, or the `model` setting.

If the ID is deliberate, leave it alone, because the session sends it exactly as you wrote it. In that case, correct the context window if Claude Code assumes the wrong one for that ID.